# Pulling Cowork sessions from several Claude apps

Dmitri administers Claude for a consultancy on an Enterprise plan, where Chat and Cowork remain separate options. Consultants start Cowork tasks at their desks and on their phones, and when Dmitri needs a record of a session, he asks the person to copy it into an email. He wonders whether work started on a phone can be retrieved without that step.

The Compliance API is the right tool. On Enterprise plans, Cowork sessions via Claude, Claude Desktop, and Claude Mobile are captured in the Compliance API. All three apps are covered, so Dmitri doesn't need a separate collection habit for each one. He can retrieve the sessions through the Compliance API instead of relying on consultants to forward them. This capture is an Enterprise plan capability.